**Q: So every pause error in `anthropic_beta_deployment` means something was either archived or not found, right?**

A: Not all of them. The Anthropic Terraform provider's `anthropic_beta_deployment` data source holds a failed run's error at `paused_reason.error.error`, which has 14 variants. Five are "archived" errors and five are "not found" errors, which leaves four that fit neither group: `mcp_egress_blocked_error`, `organization_disabled_error`, `self_hosted_resources_unsupported_error` and `unknown_error`. A configuration that checks only the "archived" and "not found" variants of a paused Claude Managed Agents deployment would miss these four.